Pasting the wrong identifier is an easy slip when you write a key policy for a customer-managed encryption key (CMEK) on Claude Platform on AWS, because each workspace can be referred to in two ways. Check the destination first. After `workspace/` in `arn:aws:aws-external-anthropic:<REGION>:<AWS_ACCOUNT_ID>:workspace/<WORKSPACE_ID>`, the value should start with `wrkspc_`, which marks the workspace ID; a compartment ID is wrong there. In the encryption context condition of the AWS KMS policy, where the sample shows `<COMPARTMENT_UUID>`, the compartment ID is the value to use.